**Worked example: five slots and one photo in canva-creator**

An owner runs the canva-creator skill from Anthropic's small-business plugin on an approved brief. During Stage 2, the asset inventory for `Canva (social)` rows, Claude fills in a gap table with one row for each slot of each design. The template turns out to need more photos than the brief supplies, so the skill has Claude pause and ask:

```
The "Summer Carousel" template has 5 image slots. The brief gave me 1
photo (bloom_summer.jpg). How should I fill the other 4?

  1. Reuse the same photo across all 5 slots
  2. You send me 4 more photos (file paths)
  3. Pick a simpler template with fewer slots
```

No generation call is made until the owner answers. Suppose the owner sends four file paths. Claude uploads the photos with `POST /v1/asset-uploads` and polls `GET /v1/asset-uploads/{job_id}` until `status == "success"`. From each response it records `asset.id`. The skill states that this is the only value an autofill image field accepts properly: a file path, URL, empty string or stale ID silently renders Canva's stock landscape graphic in place of the photo. The owner then reviews the finished manifest, with each slot resolved and each image ID confirmed.

Later, in Stage 3, suppose one exported candidate shows clouds over green hills. That generic landscape is Canva's default placeholder, and the skill's visual check rejects it. Claude is to re-check the manifest for the affected slot, correct the `asset.id`, and regenerate, re-export and re-verify that single candidate. If the second attempt fails too, the owner chooses whether to skip the candidate, swap in a simpler template for it, or try once more with a different photo.